A platform engineer named Gustavo has to run managed-agents sessions on his company's own machines. His task list has four items: ask for new work in a loop, prepare a working directory with skills, execute tool calls, and keep each job from looking abandoned.

The Anthropic Go SDK ships a full self-hosted worker that covers the whole list. It is created with `environments.NewEnvironmentWorker(client, environments.EnvironmentWorkerOptions{...})`, from the package `github.com/anthropics/anthropic-sdk-go/v2/lib/environments`.

Calling `worker.Run(ctx)` polls the environment for work. For each session it sets up the workdir and skills, runs his tools (ordinary `anthropic.BetaTool` values) and keeps the work item alive until the session is done. If some other process has already claimed an item, he calls `worker.HandleItem(ctx, environments.HandleItemOptions{...})`, which does the same for that one item.